Classification, extraction and routing tend to arrive in high volume with low complexity, so speed and cost efficiency matter more for them than maximum intelligence. An app that classifies every incoming file is doing this kind of work. Anthropic's tier built for those priorities is Claude Haiku, which is quicker and cheaper than any other Claude tier. Passing `claude-haiku-4-5` as the `model` parameter selects Claude Haiku 4.5, the current version.